**Q: Could Claude Tag drop one of our BigQuery tables or load data through the API? What actually limits it?**

Two separate limits apply. The access tokens that Claude gets from the Claude Tag BigQuery connector's service-account key carry only Google's `cloud-platform.read-only` scope. Because of that scope, Google refuses BigQuery API calls that create or delete tables or run load jobs.

Queries are a different matter: they still run with whatever the service account's roles allow. The roles you granted on datasets therefore decide what a query can reach. The recommended grants are BigQuery Data Viewer (`roles/bigquery.dataViewer`) on specific datasets and BigQuery Job User (`roles/bigquery.jobUser`) on the project, which together allow read-only queries.